**When the API refuses a server or the output misses the schema on Claude Sonnet 5.6**

Two problems need a plan in any switch to Claude Sonnet 5.6. In the first, the API turns away an MCP server, and the remedy is to rename that server. In the second, a result doesn't match the schema the app supplied, so the app must handle the mismatch. The schemas themselves should be stripped of nonstandard keywords as well. Both schema steps apply to code that uses structured outputs or strict tools.